To have Claude search and analyze content held in Teams, SharePoint, OneDrive or Outlook, a team uses the Microsoft 365 connector, which works from chat, Claude Cowork or the add-ins. To have Claude present inside Word, PowerPoint, Excel or Outlook itself, a team uses add-ins from the Microsoft Marketplace. The connector and the add-ins are the two routes that Anthropic describes for Claude for Microsoft 365.